A five-person web team is tired of approving the same harmless build commands dozens of times a day, and one developer proposes turning approvals off altogether. Their lead, Hiro, wants fewer interruptions but also wants to see exactly what has been allowed.

The `/permissions` command in Claude Code gives him both. It pre-allows common safe commands, and the rules can be checked into the team's `.claude/settings.json`. This is the recommended alternative to skipping permissions entirely, because it yields fewer prompts while keeping an auditable allowlist.

Full wildcard syntax is supported, so one rule can cover a family of actions:

```
"Bash(bun run *)"
"Edit(/docs/**)"
```

The first rule covers the team's `bun run` commands, and the second covers edits under `/docs/`. Hiro runs `/permissions`, adds the rules and commits the settings file so that everyone shares them.